The competitive-analysis component of the Market Researcher plugin, listed in the Claude marketplace, is a framework for building competitive landscape decks. The framework covers four areas: market positioning, competitor deep-dives, comparative analysis and strategic synthesis. According to the plugin's listing, it is meant for use when the user asks for a competitive landscape.